A small brokerage is thinking about switching software again, and the owner wonders what happens to an automation when a tool it depends on is gone. In Anthropic's Small Business plugin, the build-agent skill's gotchas file warns against skills with no fallback. A skill that requires a connector, meaning a link to an outside tool, breaks silently if the owner loses access to that connector, and small business owners change tools constantly. The bad example is a skill that assumes the carrier portal connector exists. The good example offers a manual route when no connector is available, giving the same output with one extra step:

```
No connector for your carrier portal. Forward me the monthly statement and
I'll do the rest — same output, one extra step.
```